"Confirm Event/State Handling" is step 4 of the Zoom plugin's Probe SDK runbook, and it gives three pieces of advice for Zoom Probe SDK integrations. The stream lifecycle should be kept explicit, and the runbook names `releaseMediaStream` for this. The stats callback should stay lightweight and avoid blocking the UI thread. A snapshot of the final report should be persisted before cleanup. The plugin is a partner-built one in Anthropic's knowledge-work-plugins repository.